**The life of a skill, told through its permissions**

Follow one skill from creation to removal on Claude Models on Google Cloud (Anthropic managed), and all five skill permissions appear. Google Cloud IAM guards each step. A route requires exactly one permission from the `claude.googleapis.com` service, and Google Cloud answers a caller who lacks it with HTTP 403.

**Day one: the skill is created.** `POST /v1/skills` needs `skills.create`.

**Week two: a new version ships.** The call is `POST /v1/skills/{skill_id}/versions`. Although it creates something, the permission checked is `skills.update`. Holding `skills.create` does not authorize it.

**Any time: colleagues look around.** `GET /v1/skills` needs `skills.list`. Reading the skill and its versions needs `skills.get`:

```
GET /v1/skills/{skill_id}
GET /v1/skills/{skill_id}/versions
GET /v1/skills/{skill_id}/versions/{version}
GET /v1/skills/{skill_id}/versions/{version}/content
```

**Month three: an old version is pruned.** `DELETE /v1/skills/{skill_id}/versions/{version}` is again a `skills.update` route, and `skills.delete` does not cover it.

**The end: the skill is retired.** `DELETE /v1/skills/{skill_id}` removes the whole skill and needs `skills.delete`.

Among the predefined roles, Claude Admin (`roles/claude.admin`) and Claude User (`roles/claude.user`) can perform every step. Claude Viewer (`roles/claude.viewer`) has only `skills.get` and `skills.list`, so a viewer who tries to create, change, or delete a skill receives the 403.

A team that wants this history in its audit logs should look at the log type. The service has two types, Data Access and Admin Activity. Every skills route falls under Data Access, including the ones that write, and Data Access logs have to be turned on.